Claude Fable 5.2 retains 99.2% or more of its own English score on zero-shot Global-MMLU, a multilingual benchmark, in every published language but Yoruba, where it reaches 98.5%. Claude Opus 5.6 holds 99.0% or more of its English score everywhere except Bengali (98.8%), Swahili (98.4%) and Yoruba (97.2%). Because each percentage uses that model's own English result as its baseline, the numbers do not rank Fable 5.2 against Opus 5.6.